`auto_recording` is the meeting setting that the Zoom plugin's Meeting SDK Bot (Linux) guide, in anthropics/knowledge-work-plugins, uses to set up Zoom cloud recording through the REST API. The guide creates the meeting with a `POST` to `https://api.zoom.us/v2/users/{userId}/meetings`, sends an access token in the `Authorization: Bearer` header, and sets the value to `"cloud"` inside the `settings` object of the JSON body:

```bash
curl -X POST "https://api.zoom.us/v2/users/{userId}/meetings" \
  -H "Authorization: Bearer YOUR_ACCESS_TOKEN" \
  -H "Content-Type: application/json" \
  -d '{
    "topic": "Bot Recorded Meeting",
    "type": 2,
    "start_time": "2026-03-06T18:00:00Z",
    "settings": {
      "auto_recording": "cloud"
    }
  }'
```